**Correct me if I'm wrong, but a connect token for a Claude Enterprise MCP tunnel only lets our own servers dial in. If a copy gets out, can't the cleanup wait for next week's maintenance window?**

It shouldn't wait. A connect token is the credential that a cluster or host uses to connect to the tunnel, and anyone holding a copy could take requests that were meant for your organization's MCP servers. Cutting off that access is an Owner's job, and it starts immediately on the tunnel's page in claude.ai, where the token can be revoked. Be ready for one side effect: every cluster or host that uses the revoked connect token disconnects until it gets a new one.